# Headers nobody typed: what `ant` adds to a beta request

`ant`, the command-line tool for the Claude API, fills in parts of an HTTP request that its user never writes. Listing agents shows this well. Agents are a beta resource, so their commands sit under the `beta:` prefix, and the shortest listing command carries no header flags at all. Adding `--debug` makes the CLI print the HTTP request and response to stderr while it still lists the agents:

```bash
ant --debug beta:agents list
```

An example trace begins this way:

```text
GET /v1/agents HTTP/1.1
Host: api.anthropic.com
Anthropic-Beta: managed-agents-2026-04-01
Anthropic-Version: 2026-10-21
Authorization: Bearer <REDACTED>
...
```

The first two lines translate the command into HTTP: a `GET` of the path `/v1/agents`, addressed to the host `api.anthropic.com`. The next two lines are the CLI's own additions. `Anthropic-Beta` carries the value `managed-agents-2026-04-01`, which is the beta header that `ant` uses for listing agents, and `Anthropic-Version` reads `2026-10-21` in this example. Neither string appears anywhere on the command line.

The beta header arrives because commands in the `beta:` namespace send the appropriate `anthropic-beta` header for their resource automatically. The `--beta <header>` flag exists only to override that default, for example to opt into a different schema version.

Since the command line leaves these headers invisible, the trace is where to verify them. Whenever the question is which headers a command really sent, including `Anthropic-Beta`, `Anthropic-Version` and `Authorization`, run it with `--debug` and read the request. The API key in the last of those is redacted.